# Questions and Answers: Obligations and the `/ai-inventory` Skill

The `/ai-inventory` skill belongs to the ai-governance-legal plugin in the GitHub repository anthropics/claude-for-legal. It registers AI systems by their EU AI Act role, such as provider or deployer, and their risk tier, such as high risk or minimal.

**Does the inventory look up obligations once role and tier are known?**
It does not. The inventory holds the role, the tier and the basis for each. The skill contains no hardcoded table that maps role × tier to obligations, and it states that the omission is deliberate.

**What happens when a user asks "what are my obligations for System X?"**
Claude is instructed to carry out the analysis in conversation and tag it `[verify]`. If a formal impact assessment is needed, the request is routed to `/ai-governance-legal:aia-generation`.

**Why was it designed this way?**
The skill gives three reasons. First, mapping to articles is complex, and the AI Act is phasing in through 2027. Second, in the skill's words, "Confident-and-wrong on a compliance obligation ends up in a board memo." Third, the inventory is a registry for the lawyer, and the obligation analysis belongs to that lawyer.

**When does the topic of obligations come up in classification?**
It appears in Step 3, Recommendations, after role and tier are written. The first of three offers reads: "Want me to walk through obligations for this system? I'll do it in conversation — I don't derive them from a table." The second proposes running `/ai-governance-legal:aia-generation` to produce a full impact assessment, and the third proposes setting a next review date that is added to the inventory.